**Minimum ant version for `sessions connect`?**

*I installed the ant CLI a while ago. Will any version let me attach to a Claude Managed Agents session with `ant beta:sessions connect`?*

No, there is a version floor. `ant beta:sessions connect`, the command that attaches your terminal to an existing Managed Agents session and follows its transcript live, requires the ant CLI at version 1.32.0 or later. An installation older than 1.32.0 has to be updated first. Once you are on 1.32.0 or newer and authenticated, pass the command a session ID from your workspace:

```bash
ant beta:sessions connect sesn_011CZkZAtmR3yMPDzynEDxu7
```